A training manager at a retailer has to plan several weeks of learning for analysts who are about to build on Claude through Google Cloud's Vertex AI. So far he has been stitching together bookmarked articles, and the sequence has gaps.

He can replace that patchwork with the Claude Academy course "Claude on Google Cloud", which is organized into eight topic modules. In order, they are:

1. Accessing Claude with the API
2. Prompt evaluation
3. Prompt engineering techniques
4. Tool use with Claude
5. Retrieval Augmented Generation
6. Features of Claude
7. Model Context Protocol
8. Agents and workflows

One module per week would give him an eight-week plan that starts with a first API request and ends with agents. The course uses Claude Haiku 4.5 as its model.